Enabled citations on `search_result` blocks (citable developer content in the Claude Messages API) work without special prompting. Supported models such as claude-opus-5-6 cite the blocks automatically: the developer asks the question, and citations appear on those text blocks of the response that draw on the content. A prompt that asks for only JSON is the exception, because the response might then contain few or no citations. Managed Agents is a separate case, as its `agent.message` events don't include citations.